The computer-use-best-practices quickstart in anthropics/claude-quickstarts is a focused, pedagogical demo of Claude computer use. It runs locally, with no Docker, and it targets macOS only. Three parts of it are specific to the Mac: the key handling, the `pyautogui` backend and `sandbox-exec`. Its README states that a containerized or Linux variant is out of scope for the project.